**Comparing organization entries and workspace entries in the Rate Limits API**

Claude Platform's Rate Limits API returns two related record types, and a developer modeling them in a database needs to know where they differ.

An organization record comes from `/v1/organizations/rate_limits`. The response wraps records in a `data` array next to `next_page`, which is `null` in Anthropic's single-page sample. A record has its own `id`, such as `rlt_01NwFawrTvAijwqn8AjKVBPS`, the type `rate_limit`, and three descriptive fields: `group`, `models` and `limits`. Each limit is a plain `{type, value}` pair. This is the sample's batch record:

```json
{
  "id": "rlt_01EyY8kq14eviKJPgepbgBH4",
  "type": "rate_limit",
  "group": { "type": "batch", "id": "rlg_01Wn3pBz6kCg9vHtQ7mLxD5a" },
  "models": null,
  "limits": [{ "type": "enqueued_batch_requests", "value": 500000 }]
}
```

It shows two things a schema must allow. `models` can be `null`, which is why Python code tests `if entry.models` before joining names, and `group` can lack `display_name`. Its only limiter is `enqueued_batch_requests`.

A workspace record comes from `/v1/organizations/workspaces/{workspace_id}/rate_limits` and has the type `workspace_rate_limit`. It keeps `group`, `models` and `limits`, and identifies itself with `workspace_id` and `rate_limit_id`. In the samples, `rate_limit_id` repeats the organization record's `id` for that group: `rlt_01NwFawrTvAijwqn8AjKVBPS` appears on both sides for the group labeled "Claude Opus 5.5".

The two lists need not be the same length. The sample organization has three records, while the sample workspace's default response has two, with no batch record. That gap means the workspace overrides nothing for batches and is bound by the organization's limits for the group. A join should therefore fill such a row from the organization record instead of marking it unlimited.